A developer building search over lengthy legal filings with Claude should ask two things: are the documents large, and is it crucial to retrieve information precisely? If either holds, the customary method of searching with an LLM, a basic form of retrieval-augmented generation (RAG), might not be enough. The alternative to weigh ranks short Claude-written summaries of the documents against the query, and it goes by the name summary indexed documents.